**I'm scripting the Agent Sandbox `v1beta1` migration for self-hosted Claude Managed Agents on GKE. Which parts belong inside my for-each-environment loop, and which go outside it?**

Three parts repeat per environment:

* Editing the sandbox values file (`cma-values.yaml`).
* Switching the sandbox chart, using that environment's own namespace, Helm release, values files and `--set` options.
* Updating owner references in the environment's namespace.

Two parts have cluster scope. The loop that re-stores objects as `v1beta1` already covers the whole cluster, and the `storedVersions` patches on the four custom resource definitions run once for the cluster.

One outer loop won't fit the sequence. The values edits and chart switches come first, then the re-store loop, then the `storedVersions` patches, and the owner-reference updates come last.